`.with_streaming_response` lets you stream the HTTP response body yourself in the Anthropic Python SDK. It has to be used as a context manager, a `with` block, so that the response is reliably closed. Inside the block you can read headers and go through the body, for instance line by line with `iter_lines()`.

```python
from anthropic import Anthropic

client = Anthropic()

with client.messages.with_streaming_response.create(
    max_tokens=1024,
    messages=[{"role": "user", "content": "Hello, Claude"}],
    model="claude-opus-5-6",
) as response:
    print(response.headers.get("request-id"))

    for line in response.iter_lines():
        print(line)
```